For a car-wash chain's maintenance agent, a developer has added a prompt line begging it never to edit the chemical-dilution table. The table must read identically from the first step of a session to the last, and a polite request is a weak guarantee.

The agent runs on Claude Managed Agents with a self-hosted sandbox, and the table is in a memory store marked `read_only`. That setting only prevents uploads to the store that Anthropic hosts. The working copy, which the SDK's `EnvironmentWorker` (Python, TypeScript or Go) places under `/mnt/memory/`, can still be changed with `bash`, and later tool calls in the session would read the altered file until the store next changes that memory.

Either of two measures closes the gap. Disable the `bash` tool, which suits an agent that needs no shell. Or mount the memory path read-only, which suits this agent because it still runs diagnostic scripts.